**`allowed_tools`, `disallowed_tools`, and `append_system_prompt` in plugin evals**

`allowed_tools` (default `[]`) lists the tools that a `claude plugin eval` case wants. It can't grant anything beyond the read-only set on its own; that takes the `--allow-tools` flag on the run. `disallowed_tools` lists exact built-in tool names to remove from the case. `append_system_prompt` is text appended to the system prompt of the child session, the `claude -p` process in which the agent under test runs. Plugin evals need Claude Code v2.1.269 or later.

```yaml
---
allowed_tools: [Read, Glob, Grep, Skill]
disallowed_tools: [Agent, TaskStop]
---
```